**We're on Claude Platform on AWS. A workspace saved successfully with a bucket we'd retired, so I take it Anthropic can write to it again?**

A successful save doesn't show that. On Claude Platform on AWS, and in any setup whose IAM roles have fixed names, Anthropic doesn't check a bucket with **Draining** status (one a workspace used before but none uses now) ahead of the save. The save can go through even though Anthropic can't write to the bucket.

The rule for customer-owned Amazon S3 storage with Enterprise Frontier Safeguards (EFS, in beta) is not to select a bucket whose IAM roles were removed until the roles are back. With Terraform, a later apply creates them again. With CloudFormation, deploying the template again doesn't restore Anthropic's access, so contact your Anthropic account team before selecting the bucket.